In the Parameter Fixation Strategy, a reference file of the scientific-problem-selection skill in Anthropic's Bio-Research plugin, project parameters are defined as the choices that define a research project. Eight common ones are listed: system (which organism, cell type, tissue or molecule), question (which biological phenomenon to study), tool or method (which experimental approach), application (what practical use or goal), output (what form results take), collaborators, timeline and resources.